**Briefing: Anthropic's case for Agent Skills and its advice to newcomers**

*The position.* In "Building agents with Agent Skills," dated January 22, 2026, Anthropic wrote: "We're converging on an architecture for general agents, and skills provide a paradigm for shipping and sharing new capabilities." A skill, in this usage, is a folder of instructions, scripts and resources built around a SKILL.md file, which an agent loads when it needs specialized expertise.

*Where Anthropic placed the value.* The company argued that the real value emerges from a knowledge base built collectively. It named three activities: capturing expertise, transferring it across teams, and making every agent more capable than the last.

*The first move.* Anthropic's suggested starting point is a choice of surface. A newcomer decides whether they build on claude.ai, the Claude API or Claude Code, and works from the resources that the article lists.

*The work involved.* According to the article, creating a skill has five steps. The author identifies a task they repeat and writes the SKILL.md file. They then add whatever scripts and reference files the instructions point to, install the skill, and finish by testing it on real tasks.

*Help available.* Authors can turn to skill-creator, itself a skill, which sits in Anthropic's public skills repository and can guide a user through those steps. For the question of what makes a skill work well, Anthropic refers readers to its "Skill authoring best practices" guide.